**`exclude_tools` as a fix, and its price**

`exclude_tools` lists tools whose results are never cleared by `clear_tool_uses_20250919`, the tool result clearing strategy of context editing on the Claude API (beta `context-management-2025-06-27`). Use it when Claude loses needed information from one tool's results, accepting that those results keep occupying context. Java and PHP name it `excludeTools`; C# and Go name it `ExcludeTools`.

```python
context_management={
    "edits": [
        {"type": "clear_tool_uses_20250919", "exclude_tools": ["web_search"]}
    ]
}
```